**New to Agent Skills here. My scripts import a couple of libraries. Where do I declare those, and how do I know they'll exist?**

List the required packages in `SKILL.md`, the Skill's main instruction file. Then verify each one against the Code execution tool documentation, because Skills run in the code execution environment.

The check matters most on the Claude API, where that environment has no network access and can't install packages at runtime. On claude.ai, installing from npm and PyPI is possible. If a bundled script imports `pypdf`, for example, name `pypdf` in `SKILL.md` and confirm its availability before you rely on the script through the API.